**Q: In my Zoom Video SDK web app I keep a flag for whether the local user is sharing. What if they get cut off without ever clicking my stop button? How would I know?**

Subscribe to `passively-stop-share`. The Zoom Video SDK for Web emits this event when the local user is forced to stop sharing, and the payload is the reason. The Zoom plugin's screen-share guide includes an example class, `ScreenShareManager`, that tracks sharing in an `isSharing` flag, and it uses this event to set the flag back to false:

```javascript
this.client.on('passively-stop-share', (payload) => {
  console.log('Forced to stop sharing. Reason:', payload);
  this.isSharing = false;
});
```

In that class, `isSharing` becomes true after `startShareScreen` succeeds and is otherwise cleared only in its `stopSharing()` method, so this handler covers the forced case.